**`EACCES` at the end of a "path escapes plugin directory" message**

When a Claude Code "path escapes plugin directory" message ends with `EACCES`, the remedy is to restore your execute permission on every directory leading to the file or folder that the plugin's path names. Begin with the directories above the path. Next, follow each symlink you reach and check the directories leading to its destination. Other error codes at the end of the message have their own causes and steps.